**Q: I inherited an Inference hooks setup in our Claude Enterprise organization. How do I read the settings page to know whether anything is being blocked?**

Check **Enforce verdicts** first, then **Mode**. Together they put Inference hooks, which collect allow or deny verdicts from your AI security server, into one of three states:

| **Enforce verdicts** | **Mode** | State |
| --- | --- | --- |
| Off | Any | Off: the server is never contacted and nothing is inspected |
| On | **Shadow mode** | Shadow: the server returns verdicts, and a deny blocks nothing |
| On | **Allow the request** or **Block the request** | Enforcing: a deny blocks the request |

Blocking on a deny occurs only in the last row. In the shadow state your server still receives whatever your organization chose to check.